**A Claude Code cloud session with nothing customized**

Picture a Claude Code cloud session that begins with only the pre-installed tools, runs no setup script, and has no variables defined by its environment. On the network, it can get to package registries and other domains on the allowlist, under the access level called **Limited**. This describes a session in the **Default** cloud environment, which has no configuration of its own.